When putting a file into the Claude Files API from Go, a developer might guess that the method is named `New` or `Create`. Both guesses are wrong for this service. In the Anthropic Go SDK (version 1.65.0 and up, no beta header), the arguments go into an `anthropic.FileUploadParams` struct, and the call that takes them is `client.Files.Upload`.

```go
// report is an open file
meta, err := client.Files.Upload(ctx, anthropic.FileUploadParams{
    File: anthropic.File(report, "report.pdf", "application/pdf"),
})
```